A finance lead named Rohan is preparing next year's hiring budget. His board wants to know what one more engineer would cost, how that cost compares between countries, and whether opening a local company is cheaper than hiring through a third party. A candidate has also asked what would land in her bank account.

Four calculation tools in the Deel plugin for Claude match those four questions:

```
calculate_employment_cost
calculate_employment_cost_for_multiple_countries
calculate_eor_versus_entity_hiring_costs
calculate_take_home_pay
```

The first covers employment cost and the second extends it to multiple countries. The third compares hiring through an EOR (employer of record) with hiring through an entity, and the fourth covers take-home pay. Deel's listing in the Claude marketplace says payroll calculations are run in natural language once Claude is connected to the user's Deel account through "Add to Claude".